A plugin or skill that simply carried a name like `anthropic-skills` or `claude-ai` was no longer covered by the matching allow rule in Claude Code 2.1.282; only skills synced from claude.ai were. The two rules affected were:

```
Skill(anthropic-skills:*)
Skill(claude-ai:*)
```

Version 2.1.283 reverted the reservation of the `claude-ai` name, which returned the second rule, `Skill(claude-ai:*)`, to plain prefix matching.